A father planning a short family getaway opens a sporting-goods app and doesn't want to hunt through three categories one at a time. He types, "I need a tent, sleeping bag, and stove for a weekend trip with two kids."

If the app runs the shopping agent from Anthropic's commerce blueprint, the agent can take it from there. It can search the store's catalog and assemble the right set of items, including multi-item requests like his. It can remember his preferences and tailor what it suggests.

The results need not arrive as a block of text. The agent can show products, comparisons and the cart right in the conversation, so he can compare tents without leaving the chat. Once he has chosen, the agent can build the cart and hand it to checkout.